A red short-dash line (#ef4444, pattern 4,4) on a codebase map signals async events or pub/sub. Green dashes (#10b981, pattern 6,3) mark function calls and API invocations, while a solid blue line (#3b82f6) shows request/response traffic and data passing. These styles correspond to the connection types `event`, `tool-call` and `data-flow` respectively, as listed in the code map template that belongs to the playground skill in Anthropic's Playground plugin.